Reading and updating a shared workspace from Claude, including its pages, tables, comments, files and assigned tasks, is the stated purpose of one plugin in the Claude marketplace. That access comes with a condition: it operates with the permissions the user grants at sign-in. The workspace in question is an ActVox workspace, and the plugin carries the same name, ActVox.